On a low-energy day, someone with a chronic illness may need their calendar rebuilt around what matters most, with everything else moved to later in the week. They may also want their medication log updated or want to check what they missed. About 50 tools make such requests possible, and they are shared between the Claude-based voice and text agents of Juno, an AI health assistant for chronic illness.